**Q: My manager wants a dashboard and I haven't decided what goes on it. I heard the Automations.app Data Studio plugin can help at the planning stage, before any charts exist. True?**

True. The Data Studio Skills - Automations.app plugin, listed in the Claude marketplace, has a planning skill called `data-studio-dashboard-brief`. It does three things: plans a Data Studio or Looker Studio dashboard, chooses the KPIs (key performance indicators) to show, and specifies a layout for the report. The listing ties this work to "a real business decision," so the plan is built around a decision the dashboard should support. Looker Studio is the former name of Google Data Studio, and the skill's description mentions both names.